**I'm new to this and was asked to clean out old plugins from our organization with a Node script. How do I get all of them, and how do I get rid of one?**

The Anthropic TypeScript SDK covers both steps under `client.beta.organization.plugins`, which is a beta resource:

```ts
client.beta.organization.plugins.list({ ...params })
// -> BetaPluginsPageCursor

client.beta.organization.plugins.delete(pluginID, { ...params })
// -> BetaDeletedPlugin
```

Start with `list`, which calls GET /v1/organizations/plugins and returns a `BetaPluginsPageCursor`. To remove a plugin, pass its ID to `delete`. That sends DELETE /v1/organizations/plugins/{plugin_id} and returns a `BetaDeletedPlugin`. Take care not to mix this up with `client.beta.organization.analytics.plugins.list`, a different method that returns a `BetaAnalyticsPluginActivitiesPageCursor`.